**Q: Criteria for judging a competitor's messaging in `/competitive-brief`?**

There are five, grouped under Messaging Strengths and Vulnerabilities in the competitive-brief skill of the marketing plugin, in Anthropic's knowledge-work-plugins repository. Each is assessed for every competitor's messaging:

- **Clarity** asks whether a first-time visitor can understand what the company does in 5 seconds.
- **Differentiation** asks whether the positioning is distinct or generic.
- **Proof** asks whether claims are backed up with evidence.
- **Consistency** asks whether the messaging is consistent across channels.
- **Resonance** asks whether the messaging addresses real customer pain points.

Clarity is the only one of the five with a number attached, the 5-second test.